Suppose an admin asks `@Claude what can you access from this channel?` in Slack and a tool they connected is absent from the answer. With Claude Tag (Team and Enterprise plans), there are two things to check. The tool may not be listed among Claude's connections at all, which calls for connecting it again, or it may be listed without applying to that particular channel, which its own page will show. Both are checked at `claude.ai/admin-settings/claude-tag`, under **Claude's access**, on the **Claude's connectors** tab.